An agent that posts event listings to community calendars, running on `claude-opus-5-6`, sometimes clicks a button that has vanished. The developer fears one such failure will crash an overnight run, so she considers returning fake success text.

With the browser toolset in Anthropic's Python and TypeScript SDKs (beta), a failing driver member doesn't end the run. When a member or the SDK raises `ToolError`, Claude reads its message as an error result and the run continues. She can raise it (throw it in TypeScript) with wording she chooses, for example that the button is no longer on the page.

Any other exception, apart from `ToolsetUsageError`, also becomes an error result and lets the run continue. Claude reads it as `ClassName: message` in Python or `Error: message` in TypeScript. `ToolsetUsageError` is the one that stops the run, and Claude reads nothing for it.